**Q: thesis-tracker workflow, start to finish?**

There are five steps in the thesis-tracker skill from the equity-research plugin of Anthropic's anthropics/financial-services repository:

1. **Define or load the thesis.** Claude records a new investment thesis or picks up an existing one.
2. **Update log.** Each new data point or development gets an entry.
3. **Thesis scorecard.** A running table compares each supporting argument, called a pillar, with its current status.
4. **Catalyst calendar.** Upcoming events that could prove or disprove the thesis are tracked in a table.
5. **Output.** Claude produces a thesis summary in concise markdown or a Word document.

The summary in step five includes the scorecard, recent updates and the current conviction level.